Why might one request to a language model like Claude come back sooner than another? Several factors can play a part: how complex the prompt is, how complex the generated response is, the state of the network, the capabilities of the hardware, and the size of the model. The resulting gap between sending a prompt and getting the output matters greatly in interactive experiences, chatbots and real-time applications, where faster answers are crucial. That gap is called latency.